**Why context compounds in a multi-turn Claude API agent**

Most tokens in an agent loop are intermediate: a tool result is read, a decision is made, and the result has done its work. The tokens do not leave on their own, though. Unless the application manages the conversation, a large tool result is part of the input on every following turn and keeps occupying the context window long after its useful content has been extracted.

The Claude Cookbook's cost optimization notebook, published August 9, 2026, measured this with an insurance agent running on an Opus model. The agent adjudicated three claims in a single conversation, with prompt caching enabled and no context management. On turn 1 it held 13,239 tokens. A tool then returned a 5,000-row claims ledger, and turn 2 carried 148,483 tokens. From there through turn 11 the context stayed between roughly 149K and 154.5K tokens, and the run cost $1.7945.

Prompt caching, which reuses earlier tokens on later turns instead of reprocessing them, was on for the whole run and did not make the window smaller. The ledger's roughly 135K tokens were written to the cache once, and each turn after that still read about 148K to 153K tokens back from it.

The Claude API feature for removing such content is context editing, which the notebook enabled with the beta flag `context-management-2025-06-27`. It prunes stale material that would otherwise linger in the loop, and it has two clearing edits. `clear_tool_uses` handles older tool results, and `clear_thinking` handles thinking blocks from earlier turns.